**Q: Our team works in design, implement, test order and we want a check before each commit. Where do Claude Code subagents fit?**

Anthropic's April 2026 guide recommends them in both places. Before changes are finalized, an independent subagent (a separate Claude instance with its own context window) can verify that the implementation isn't overfitting to tests or missing edge cases. The stated benefit is catching issues that familiarity with the code might obscure. The guide calls a staged process like yours a pipeline workflow, meaning sequential stages with clear handoffs. Each subagent concentrates on its own phase, without context from other stages creating noise.